# Decision guide: should this tool run with async tools?

Async tools are part of Claude Managed Agents, which is in beta. Use these questions to decide whether a custom tool, meaning one that your client executes, should run in the background.

**Is the tool slow, and is there other work for the agent meanwhile?** If so, async tools fit. A deploy is a good case: while it proceeds, the client can ask the agent in the same session to draft the release note.

**Must the tool be redefined?** No. The ordinary declaration is enough, and async tools are turned on at session creation. This Python call creates a suitable agent, whose ID is then in `agent.id`:

```python
agent = client.beta.agents.create(
    name="Release Agent",
    model="claude-opus-5-6",
    tools=[{
        "type": "custom",
        "name": "deploy",
        "description": "Deploy a Git branch to staging",
        "input_schema": {
            "type": "object",
            "properties": {"branch": {"type": "string", "description": "Branch name"}},
            "required": ["branch"],
        },
    }],
)
```

**What permission does the tool have?** Custom tools created through the API default to `always_allow`. A simple client that launches work immediately on `agent.custom_tool_use` and ignores the permission outcome should be limited to tools with that setting.

**What must the client send?** Both kinds of event below go through `client.beta.sessions.events.send(session_id, events=[...])`:

| Purpose | Event |
|---|---|
| Message the agent, even mid-call | `{"type": "user.message", "content": [{"type": "text", "text": text}]}` |
| Return the tool's outcome | `{"type": "user.custom_tool_result", "custom_tool_use_id": call_id, "content": [{"type": "text", "text": text}], "is_error": is_error}` |

In the result event, `call_id` comes from the `id` of the `agent.custom_tool_use` event that requested the call.